**Allowing package managers just lets the sandbox download things, right? It can't push or publish?**

That assumption is wrong. A Claude Managed Agents (beta) cloud environment grants network access by host, not by operation. Once a host is allowed, whether through `allowed_hosts` or through `allow_package_managers` (the flag that opens public registries and code hosts), the sandbox can send it any request. That includes uploads such as `git push` and package publishing, using any credential the command supplies.

Go's module services are the exception. Under `limited` networking, hosts such as `proxy.golang.org` accept only some `GET` and `HEAD` requests. For other allowed hosts, such as `github.com` or `registry.npmjs.org`, treat the access as covering writes as well as reads.